**Many related documents, or one very long one**

Two summarization jobs call for the same approach with Claude. In one, you hold a large set of documents, perhaps all concerning one client, and want an overview that draws on all of them. In the other, there is just one document, but it is very long. For both, the Claude Cookbook summarization guide suggests breaking the text into smaller chunks, summarizing them separately, and merging those summaries afterward. The technique is chunking, and the guide's term for the combined process is meta-summarization.